**My plugin's name is definitely unique, yet Create Plugin still gives me a 409. I thought 409 only meant a duplicate plugin name?**

A skill inside the Plugin can conflict too. When a Plugin is going into the organization's library marketplace, which is the destination if you omit `marketplace_id`, `POST /v1/organizations/plugins` refuses it with HTTP 409 and error code `skill_name_taken` if one of its skills has the name of an organization skill that the Plugins API does not list. `details.skill_name` tells you the conflicting name.

Either rename the skill in your Plugin or remove the organization skill in claude.ai. The Plugins API is available only to Claude Enterprise organizations, not to Claude Platform (Claude Console) organizations or organizations with HIPAA readiness enabled.